**Keeping your Claude data when you close your account**

Suppose a Claude Pro user plans to delete the account but wants to hold on to earlier conversations. Waiting until after deletion will not work, since saved chats are no longer accessible at that point and the deletion cannot be undone. Anthropic's recommendation for this situation, which applies across consumer accounts on Claude Free, Pro and Max, is to export the data ahead of deletion.